**Is there anything in the Claude marketplace for working with Juro contracts?**

Yes. The Claude marketplace has a listing called Juro contracts, which covers Juro's MCP server. Once it is connected, the server gives users access to contract intelligence directly from Claude, so they can query their contracts and work with them at any stage of the contract lifecycle. The listing's own one-line description reads "Query & work with contracts effortlessly throughout the lifecycle to agree contracts faster." It is added from the listing page with the Add to Claude button.